Mei leads a mobile team and uses a background script to tell Claude the current sprint goals whenever a Claude Code session starts. On resuming, she sees that the script ran, yet Claude received nothing new.

Her script is an async `SessionStart` hook: a command hook with `"async": true` on the session-start event. It runs every time the event fires, but Claude Code v2.1.295 and later skips its output when the `additionalContext` and `systemMessage` text matches what Claude last received from that hook. The exception is when a synchronous `SessionStart` hook has added other text since.

Mei doesn't need to force a repeat. Claude Code delivers the text when it changes, so new sprint goals get through. It also delivers the text again the next time the hook runs after a compaction or `/clear`. Neither field's text appears in her terminal.